A tutoring app built by Nadia keeps one long conversation per student, and the history she resends has grown very large. She would like to swap the old turns for a summary and carry on from there.

`BetaCompactionConfig` in the Claude beta Messages API does this. It compacts the whole conversation and returns a signed `compaction` block, alone. The block stands in for the messages that it summarizes.

The procedure has two steps. First, Nadia sends a request with the compaction parameter and receives the `compaction` block by itself. Then, in a later request, she sends that block back as the first item in `messages`, in place of the messages it summarizes. Both details count: the block goes first, and it replaces the summarized messages instead of sitting beside them.